Google's other remote MCP servers, beyond BigQuery, take the same **Client ID**, **Client secret**, and **Authorization server** values as the BigQuery entry in Claude Desktop on third-party inference; the authorization server is `["https://accounts.google.com"]`. The Google Workspace servers cover Gmail, Drive, Calendar, Docs, Sheets, Slides, and Chat. Each one has its own URL and prerequisites, such as MCP services and APIs to enable in the Google Cloud project, which Google's guide to its Workspace MCP servers lists.